Quarkus Agent is a plugin listed in the Claude plugin marketplace and made by Quarkus. It takes the form of an MCP server, a server that exposes tools for AI coding agents to call. With it, an AI coding agent can create Quarkus applications, manage them, and interact with them.